With **Enforce verdicts** on, Inference hooks in Claude Enterprise gate Claude on your AI security server's verdict for each check you have enabled. With it off, switches such as **Check prompts and tool calls** and **Check files** (beta) send nothing, which makes it the main control. Switching it off ends all checks and leaves your configuration intact. In either direction, expect about a minute before every Anthropic server has the change; requests already in flight finish under the previous setting.